**I only want what an Artifact contains right now, and I don't have a version ID. Does Anthropic's Compliance API have a call for that?**

Use Download Code Artifact Content, whose path needs only the Artifact's ID:

```
GET /v1/compliance/apps/code/artifacts/{artifact_id}/content
```

It returns the Artifact's current content as the response body. The body is streamed in chunks, and no `Content-Length` header is sent. When you do need one specific version, a different endpoint covers it: Download Code Artifact Version Content, at `GET /v1/compliance/apps/code/artifacts/{artifact_id}/versions/{version_id}`, which streams its body in the same chunked way.